Writing a full MCP (Model Context Protocol) proposal takes effort, and a Working Group may want feedback on direction, dependencies, and major concerns first. SEP-3398, accepted on 2026-10-14, offers a way to get that early feedback: the Working Group lead, or the Core Maintainer designated to represent the Core Maintainer group, asks for a pre-review. No one is required to use it, and favorable comments there neither grant acceptance nor hold a place in the release scope.